Two reference documents for Claude Fable 5.1 live on two different hosts. The system card, which reports safety evaluations and deployment decisions and also covers Claude Mythos 5.1, is on www.anthropic.com at https://www.anthropic.com/claude-fable-5-1-mythos-5-1-system-card. The system prompt, which Claude Fable 5.1 uses on claude.ai and the Claude apps, is part of the documentation on platform.claude.com at https://platform.claude.com/docs/en/release-notes/system-prompts/claude-fable-5-1.